**Why would `k12-check-for-understanding` need my grade level if I just ask for a fractions check?**

Because "fractions" spans several grades, and the grade points to the standard. The `k12-check-for-understanding` skill explains that the standard decides the number values, the representations, and what counts as on-grade, so the answer changes the items themselves. That is why the skill has Claude ask for the grade in Step 1 (Clarify), before Step 2, where the check is grounded in the standard. The question comes up only when the grade is not stated and can't be inferred from the request.